A logistics company's Go service asks Claude to classify delivery complaints. The team has set up tracing and expects the Claude API's own timing records to appear with their service's records, yet the two never link up. Inspecting an outgoing request shows no header identifying the trace.

The cause is a default in OpenTelemetry for Go: it registers no propagator. A propagator is the component that writes trace context into request headers. When none is registered, the Anthropic Go SDK sends no `traceparent` header, so Claude API spans (the timed records from the API side) cannot join the trace. The fix is one line next to the tracer provider registration:

```go
otel.SetTracerProvider(provider)
otel.SetTextMapPropagator(propagation.TraceContext{})

client := anthropic.NewClient()
```

Here `provider` is the team's existing tracer provider, and `propagation` comes from `go.opentelemetry.io/otel/propagation`.